**Getting Claude Enterprise features under a BAA**

Buying a standard Claude Enterprise plan does not, on its own, bring any feature under Anthropic's Business Associate Agreement (BAA). Coverage begins only when the Primary Owner of the organization does two things: turns on HIPAA compliance and accepts the BAA. The acceptance can happen right there during activation, which is found in the organization settings under "Data and privacy."